**We have one service on Claude's Messages API and one on Managed Agents. Can a shared config file set thinking for both?**

Only the Messages API service has anything to configure. Thinking, the reasoning Claude does before it writes an answer, is controlled differently in the two products. On the Messages API, the control is the `thinking` request parameter, for example `thinking={"type": "adaptive"}` in the Python SDK. On Managed Agents, thinking is always on and Managed Agents picks the thinking configuration itself. The agent definition has no `thinking` field, so a shared value has nowhere to go on that side. Keep the thinking setting in the code that builds your Messages API requests, and leave it out of the agent definitions.